During tech week, a theater's stage-management assistant is told mid-conversation to list cues by number only. The developer knows the instruction is lost when the chat is summarized, so the code re-adds it for a single request and then drops it.

Under on-demand compaction, a Messages API beta on select models (header `compact-2026-09-04`), `role: "system"` messages in the summarized range lose their text instructions and any per-message effort level once the `compaction` block, the signed summary, replaces them. Restoring either one takes a new `role: "system"` message, sent right after the next new `user` turn. The order in `messages` becomes:

1. the `compaction` block
2. the new `user` turn
3. the restated `role: "system"` message

That message then stays in the history from then on, so the one-request approach is wrong. Tool changes, and setups that keep turns after the block, have separate placement guidance.